Each time a warehouse picker scans a damaged box, a handheld app writes a one-line note, and the picker stands still until it appears. The developer first considered Claude Mythos 5.2, which requires verification and is rated Moderate for latency.

Two models in the lineup are quicker and cheaper:

| Model | Latency | Input / output per million tokens | Knowledge cutoff |
| :-- | :-- | :-- | :-- |
| Claude Mythos 5.2 | Moderate | $8 / $40 | June 2026 |
| Claude Sonnet 5.6 | Fast | $2 / $10 | October 2026 |
| Claude Haiku 5.5 | Fastest | From $0.10 / $0.50 | June 2026 |

Claude Haiku 5.5 is the first candidate for a short note, with Claude Sonnet 5.6 next. The ratings are comparative, relative to the current lineup, and are not timings. Actual latency depends on prompt length, output length and thinking effort, so he keeps prompts short and measures on the device.